**Can I still pin model versions in Claude Code when it reaches Google Cloud's Agent Platform via our gateway, or does that only work on a direct connection?**

Pins work through an LLM gateway too, the gateway being the proxy your organization puts between Claude Code and the provider. Set `ANTHROPIC_DEFAULT_OPUS_MODEL`, `ANTHROPIC_DEFAULT_SONNET_MODEL`, and `ANTHROPIC_DEFAULT_HAIKU_MODEL` to the model IDs you want, just as in the regular Agent Platform setup.

The Haiku variable has a side effect: once `ANTHROPIC_DEFAULT_HAIKU_MODEL` is set, background tasks such as session titles run on that model as well. Also, if your Claude Code version doesn't recognize a pinned ID, features like effort levels or extended thinking can remain off until you declare the model's capabilities with `ANTHROPIC_DEFAULT_OPUS_MODEL_SUPPORTED_CAPABILITIES` or its Sonnet or Haiku counterpart.